**Sending identity, history and tools together**

For Claude to answer as a company's assistant and be able to request a quote, one request has to carry several things: who the assistant is, what has been said, and which tools are available. In Anthropic's Python support example, the identity prompt goes in `system`, the conversation in `messages` and the tool definitions in `tools`, with a token limit of 2048. All of them are passed to `messages.create` on an `Anthropic()` client:

```python
client.messages.create(
    model="claude-opus-5-6",
    system=IDENTITY,
    max_tokens=2048,
    messages=messages,
    tools=TOOLS,
)
```